**Q: Smallest eval that can check a preserved-thinking fix? We have nothing built.**

Three parts are enough for fixes that affect behavior on Claude API models with preserved thinking, such as Claude Sonnet 5.5:

1. **A frozen set** of 20-30 real conversations from your captured traffic.
2. **A per-conversation judgment**, whichever is cheapest for the workload: golden outputs to diff against, a short rubric, or an automated checker.
3. **A runner** that replays one configuration and reports the pass rate beside the break share.

Break share is the share of conversations in which an edit to earlier history invalidated `thinking` blocks. With both numbers side by side, you can see whether a fix kept more reasoning without lowering quality.